**Q: I see Claude in Chrome, the Google Workspace connectors, and Claude for Google Workspace. Aren't these basically the same thing? I want Claude to edit the deck I have open.**

They are three different things, and you want Claude for Google Workspace. That extension, in beta for Pro, Max, Ultra, Team, and Enterprise plans, puts Claude inside a specific Google Docs, Sheets, or Slides file and lets it edit that file directly from a sidebar.

Claude in Chrome works across web pages in your browser. The Google Workspace connectors let Claude search your Drive, Gmail, and Calendar while you chat at claude.ai. Choose the connectors when you are chatting at claude.ai and need to find an email or event, and the extension when the job is changing the file in front of you.